Platform availability for Claude Managed Agents covers four options, each at beta status:

- Claude API
- Amazon Bedrock
- Claude Platform on AWS
- Claude Models on Google Cloud (Anthropic managed)

The beta header for the feature is `managed-agents-2026-04-01`. Amazon Bedrock and Claude Platform on AWS are separate entries in this list, and on Amazon Bedrock some parts of defining an agent work differently.